**Different rules for searching and for fetching**

An agent can search under one restriction and fetch pages under another. Claude Managed Agents, which uses the `managed-agents-2026-04-01` beta header, supports this because domain lists are set per tool. The `web_search` entry of the agent toolset might hold `allowed_domains`, the only hosts it can reach, while the `web_fetch` entry holds `blocked_domains`, the hosts it must never reach. In Python:

```python
{
    "type": "agent_toolset_20260401",
    "configs": [
        {"name": "web_fetch", "blocked_domains": ["ads.example.com"]},
        {"name": "web_search", "allowed_domains": ["arxiv.org"]},
    ],
}
```